`/discord:access` is the command used to manage the Discord plugin for Claude Code, a messaging bridge listed in the Claude plugin marketplace. Three things are handled through it: pairing, allowlists, and policy. These belong to the plugin's built-in access control. The command is written as follows:

```
/discord:access
```